**Decision Guide: How Palo Alto Networks Chose Claude on Google Cloud**

A team comparing AI coding tools can borrow four questions from the evaluation described in the Palo Alto Networks customer case study. Gunjan Patel, the company's Director of Engineering, led a team that assessed multiple AI solutions before selecting Claude on Google Cloud. The models that the company used at the time of the case study were Claude 3.5 Haiku and Claude 3.5 Sonnet.

**1. How well does the model handle code?** In the team's evaluation, Claude consistently demonstrated superior performance in coding tasks while maintaining high accuracy and security standards.

**2. How does the model's developer treat security?** Patel's view was that "Anthropic prioritized safety and security a lot more than other LLMs." He added that Anthropic discussed security and safety implications in every meeting, and he called that a big deal for the largest cybersecurity company.

**3. Do the platform's units and pricing support growth?** Patel praised Google Cloud's GSU (Generative Service Units) as a unit of measurement, describing them as granular and usage-based, with flexible commitment periods and pricing structures. Together with Google Cloud's provisioned throughput capabilities, they let Palo Alto Networks scale its implementation efficiently.

**4. How much work is the integration?** The case study calls the SDK (software development kit) integration crucial for deployment. Patel described the SDK for integrating provisioned throughput as seamless: "We just changed the endpoint and it just worked."

The first two answers concern Claude and Anthropic, and the last two concern Google Cloud. Each reflects one company's assessment of its own evaluation and rollout.